# One customer's spend cap, followed through four app statuses

With Linked billing, a beta feature of Claude Platform OAuth, a customer links their organization to your app so that you can bill requests to it. Each customer has a spend cap for the app, the most you can bill them in a month. The approval page, where a person links, calls it a "monthly spend limit." This case history follows one customer of an app that goes through Anthropic's review.

**Testing.** Priya is on the app's **Test users** list. She must set a cap of $50 USD or less before she can link. The amount field starts at $50 USD, and **Continue without a limit** isn't offered. She saves $30.

**In review.** Her colleague Tom, a Billing member, tries to remove the cap in the Claude Console and can't. The rules for the person who links also bind the customer's Admin and Billing members, so $50 USD is his ceiling too. A **Not approved** result would leave these rules in place.

**Active.** Approval doesn't touch the $30 cap, which stays until the customer raises or removes it. Tom raises it to $2,000, since a live app's cap is optional and has no practical maximum. New customers now see an empty amount field and the **Continue without a limit** option.

**In review again.** You rename the live app, which sends it to review. Priya's organization keeps its $2,000 cap, and an organization with no cap stays uncapped. A change to a cap during this period follows the testing rules, which stop only when Anthropic approves the rename and continue after a rejection.

If Anthropic invoices your organization for its API usage, there's no review, but the testing cap rules still apply until you publish.